# Runbook: closing out a hill-climb round

Use this sequence after scoring each round of `/claude-api hillclimb`, the loop that improves a Claude-powered app against a fixed eval. It ends in one of three actions: loop, pause and ask, or stop.

1. **Compare against the stopping condition** agreed in the plan before the loop began.
2. **Look at the remaining budget.** It guides the work and does not cut it off. Near the limit, with the score still rising or an obvious idea not yet tried, say so and offer an extension.
3. **Test for a plateau using intervals.** If point estimates have drifted over several consecutive rounds while their intervals overlap, the score has not left the noise, however upward the numbers look. Categorize the remaining failures by root cause before spending a round on more content edits.
4. **Tighten an interval if it is too wide to judge.** Append reps to the variant's `results.jsonl` and to the baseline's, which keeps the comparison fair, then rebuild the report. It recomputes from the rows on disk, so create no new round directory.
5. **Offer a new target once the original goal has plateaued.** Choose the untried guardrail metric or perf field with the most headroom, and propose pointing the analyzer (the agent that reads failures) at it on the condition that existing gains do not regress. Ask before starting, because the person who set the goal may regard the work as finished.
6. **Stop only when no metric has obvious room**, or report the best result so far and ask how to proceed.
7. **Honor check-ins.** If the user requested them and the interval has arrived, report and wait.
8. **Otherwise, begin the next round.**